**Q: I assumed the ip-legal portfolio skill pulls straight from the USPTO using our customer number. Is that how it gets our docket?**

It doesn't. According to the portfolio skill in claude-for-legal's ip-legal plugin, a direct USPTO connection via customer number is not currently available as an MCP and sits on the wish list in `CONNECTORS.md`.

The skill says it works much better when connected via MCP to an IP management system such as Anaqua, Clarivate IPfolio, AppColl, Patrix, Alt Legal or FoundationIP. That connection supplies the full docket, maintenance fee schedules and incoming correspondence. If your register is empty and such a system is connected, the skill offers to pull the portfolio and initialise the register. Without either connection, you can paste your docket or upload a spreadsheet.